Hana sells handmade ceramic cookware online and has one headline for her ChatGPT Ads campaign. She would like several versions to choose from, but she worries about wording that promises things her pots don't do.

The ad-copy-variant-studio skill, part of the OpenAI Ads Optimizer plugin by Automations.app in the Claude marketplace, drafts clear headline and description variants for ChatGPT Ads. It bases them on product and landing page claims that the user provides. Hana therefore supplies the claims herself, such as what her product page says about glazes and oven use, and the variants are drafted from those. The plugin is an independent educational set of 19 skills and is not affiliated with or endorsed by OpenAI.